The live pyvar.com API is where pyvar's market-risk functions, 71 in all, are run when they are used through the Claude marketplace plugin Pyvar Market Risk. Running them there is the job of the skill that the plugin's listing names as included, and the name of that skill is `pyvar-market-risk`.